**The `/fire` endpoint of a Claude Code scheduled task**

The `/fire` endpoint starts a run of a Claude Code cloud scheduled task (formerly called a routine) that has an API trigger. Send it a POST request with the task's bearer token in the `Authorization` header:

```text
POST https://api.anthropic.com/v1/claude_code/routines/<task ID>/fire
Authorization: Bearer <task token>
```

The task ID and token must be the real URL and token copied when the API trigger was added. Otherwise the request fails with a `401` authentication error. Cloud scheduled tasks in Claude Code are in research preview, so the API surface may change.